Trace context propagation was documented for the Agent Client Protocol (ACP) as well as for the Model Context Protocol (MCP). On the ACP side, the change is agentclientprotocol/agent-client-protocol#297. On the MCP side, the matching work covers OpenTelemetry trace context carried in the `_meta` field, and it is proposal SEP-414, dated 2025-04-25, which describes the ACP pull request as containing equivalent documentation changes.